An architecture sketch for a wedding-planning agent shows several Claude models cooperating, drawn up because the single-model version costs too much. Nothing simpler has been attempted yet.

On Claude Platform that design belongs near the end of the list. The order of levers begins with prompt caching and cache duration, then input trimming, tool search, code execution for data files, the Batch API, a prompt audit against the current model, a model upgrade, effort changes and output-length settings. Only then come the two multimodel strategies: first the advisor (a second model that the working model calls on), then the orchestrator (one model delegating subtasks to subagents). Fast mode alone follows them.

The team should plot score against spend for single models across effort levels, and add a multimodel strategy only if a gap remains that effort cannot close. That configuration must beat the single model's whole curve.